Noor, a Claude for Government tenant administrator, has built a view grouped by member and model for the past two weeks and wants exactly those rows in a spreadsheet for a department head.

On the **Analytics** page of the tenant admin portal, which is in beta, she clicks **Download CSV** and chooses **This table**. That file exports the table she loaded, up to 50,000 rows, and it is available for ranges of up to 31 days. Her two-week range qualifies.

Later she switches to a table with one row per organization and notices that **This table** has vanished from the menu. That is intended: when the table has one row per organization, the menu leaves the file out, and the **By organization** file contains those rows.